A follow-up that says only "checking in" trains the person receiving it to disregard whoever sent it. That is the reasoning behind the requirement that each message in an outreach sequence bring something the earlier ones did not. The requirement applies whether the recipient is a cold prospect, a warm or referred contact, someone who just attended a meeting, or a customer who has gone quiet. These four scenarios, each with its own message structure and timing, make up the sequence patterns reference of outreach-composer, a skill in the Small Business plugin from Anthropic.